**Porting reference: permission and confirmation field names across SDK languages**

Teams that move a Claude Managed Agents (beta) client from Python to Java, PHP, C# or Go meet the same fields under different spellings. The table lists the ones involved in approving tool calls.

| API and Python | Java | PHP | C# and Go |
| --- | --- | --- | --- |
| `permission_policy` | `permissionPolicy` | `permissionPolicy` | `PermissionPolicy` |
| `evaluated_permission` | `evaluatedPermission` | `evaluatedPermission` | `EvaluatedPermission` |
| `tool_use_id` | `toolUseId` | `toolUseID` | `ToolUseID` |
| `deny_message` | `denyMessage` | `denyMessage` | `DenyMessage` |
| `reason_code` | `reasonCode` | `reasonCode` | `ReasonCode` |

Java and PHP agree on every row except `tool_use_id`, where only the capitalization of the last letter separates them.

`permission_policy` is the field that goes into a custom tool's definition to control which of its calls can run. A custom tool is one that your application executes itself, so the ported code has to act on each call's outcome before the field is added. Otherwise it can execute calls that were denied or that nobody has approved yet.

`tool_use_id` belongs to the `user.tool_confirmation` event, the reply that settles a paused call. Its value is the ID of the tool-use event being answered. The companion field `result` (`Result` in C# and Go) takes `"allow"` or `"deny"`. The API accepts the event only when the target's `evaluated_permission` is `ask`, and responds with a 400 error in all other cases.

`deny_message` carries your explanation for a denial. The tool stays unexecuted, and the text reaches the agent inside a tool result that reports the rejection.

`reason_code` appears in the `evaluation` object that records how a call was checked. Ported code needs a fallback path for a `reason_code`, or an `evaluation` `type`, that it has never seen.